**`AccessDenied` on a Claude Tag AWS sign-in**

`AccessDenied` on the sign-in event in CloudTrail means the IAM role's trust policy didn't accept the identity token Claude Tag presented. Review the `sub` condition and the condition-key prefix, which is `identity.anthropic.com/agents:`. A denial that comes after a successful sign-in is a separate case, in which AWS denied the action itself. Start with the role's permissions policy, then look at any bucket policy, permissions boundary, or service control policy.